The `'middleware'` key of a client's `requestOptions` is where client-side refusal fallback gets switched on in the Anthropic PHP SDK. It holds a list containing a `RefusalFallbackMiddleware`, built with the fallback model, and from then on the SDK retries refused `->beta->messages` calls. This is meant for Claude providers without server-side fallback support.

```php
use Anthropic\Lib\Middleware\RefusalFallbackMiddleware;

// Give this array to the client as requestOptions:
$options = ['middleware' => [new RefusalFallbackMiddleware([['model' => 'claude-opus-4-8']])]];
```

Write the model with the provider's own ID. `MantleClient` and `Foundry\Client` are not covered, and their retry has to be coded by hand.